**Q: The "Dynamic workflow size" row has vanished from my Claude Code `/config` menu. It was there last week! Is something broken?**

Probably not. Claude Code hides the **Dynamic workflow size** row while a settings file sets the `workflowSizeGuideline` key, which is the agent count Claude aims for in dynamic workflows. The choice you make in `/config` is stored in `~/.claude.json`, and a value in any settings file takes precedence over it.

Look for a line like this in `~/.claude/settings.json`, `.claude/settings.json`, `.claude/settings.local.json`, or your organization's managed settings:

```json
{
  "workflowSizeGuideline": "small"
}
```

As long as one of those files sets the key, that value wins over whatever you picked earlier in the menu, and the row stays hidden.